The only Claude secret in a fitness app's vault is the key that generates workout plans. A junior developer, told to automate some organization housekeeping, assumes the same key will do and starts there.

That key is a Developer API key, whose job is calling Claude in one workspace or several. Managing the organization through an admin API takes its own credential, obtained before any admin call. Admin API keys and tokens are that credential, for Claude Console and Claude Enterprise organizations alike.

The fitness app builds with the Claude API, so it has a Claude Console organization. There, a Console Admin API key manages the whole organization, and only admins create one, so the developer asks an admin. In a Claude Enterprise organization, used for apps such as claude.ai, the counterpart is an Enterprise Admin API key, which manages the organization through the APIs its scopes cover.